`encrypted_content` has to survive the round trip untouched when a Claude Messages API conversation continues after a web search. Every `web_search_result` includes this field, and in later requests the API decrypts it to restore the search results in Claude's context. Removing or altering the value causes a 400 validation error. Resend the assistant's content blocks exactly as they arrived, including items like this one with the full string:

```json
{
  "type": "web_search_result",
  "url": "https://en.wikipedia.org/wiki/Claude_Shannon",
  "title": "Claude Shannon - Wikipedia",
  "encrypted_content": "EqgfCioIARgBIiQ3YTAwMjY1Mi1mZjM5LTQ1NGUtODgxNC1kNjNjNTk1ZWI3Y...",
  "page_age": "April 30, 2025"
}
```